The backend in the Zoom plugin's authentication pattern for the Meeting SDK on Electron has three jobs. It accepts meeting context inputs, it generates a short-lived Meeting SDK JWT (JSON Web Token), and it returns that token to an authenticated Electron client session. The Zoom plugin is a partner-built Claude plugin in Anthropic's knowledge-work-plugins GitHub repository for planning, building and debugging Zoom integrations.